**Four workflows across a working week in Claude for Small Business**

Claude for Small Business is Anthropic's plugin of ready-to-run workflows for Claude Cowork, the desktop app where Claude works with an owner's files and connected tools. Anthropic illustrates it with a sample week, and four of its stops follow.

**Monday, 9:40pm.** A catering inquiry arrives after close through the website, email, or chat. `/speed-to-lead`, a standing workflow on a schedule the owner sets, qualifies it, drafts a reply offering two real openings from the calendar, and logs it to the CRM (the customer relationship management system). An owner who has let the workflow run on its own finds the lead already booked on Tuesday morning. Otherwise the reply waits for an OK.

**Wednesday.** After walking a job site, the owner records a two-minute voice memo. `/proposal-builder` turns it into a branded proposal priced from past jobs. Photos, an RFP (request for proposal), or a call transcript can also be the input. The owner edits the draft, and it goes out for signature after approval.

**Thursday.** Two workflows share the marketing. `/social-content-engine` keeps the posting calendar full, and `/marketing-monday` runs weekly for the numbers and reviews. Next week's posts are written in the owner's voice with on-brand graphics, cut into every format the channels need, and staged for approval. Last week's sales by channel sit on one page with marketing results, and replies to new reviews wait for an OK.

**Month end.** `/close-month` reconciles the books against sales settlements, card spend, and payroll. Claude flags mismatches down to the transaction, writes a plain-English P&L (profit and loss statement), and assembles a close packet for the accountant.